Dynamic filtering, response inclusion and cache bypass cannot be used with Claude's web fetch tool on a Microsoft Foundry deployment hosted on Azure. Those features arrive with newer tool versions (`web_fetch_20260209`, `web_fetch_20260309` and `web_fetch_20260318`), none of which Azure hosting supports. Basic retrieval of webpages and PDF documents is still available there through the Messages API, provided that the tool's `type` is `web_fetch_20250910`. As a Python `tools` list:

```python
tools = [
    {"type": "web_fetch_20250910", "name": "web_fetch"},
]
```